**Which class am I supposed to inherit from to plug my own browser wrapper into Claude?**

Extend `BetaAbstractBrowserToolset20260801`. It is the base class for custom drivers for Claude's browser use tool, in beta in Anthropic's Python and TypeScript SDKs. A driver is the code that operates the browser. Anthropic's example subclass, `MyBrowser`, receives a `backend` (your wrapper around a library such as Playwright) along with the toolset options:

```python
class MyBrowser(BetaAbstractBrowserToolset20260801):
    def __init__(self, backend, **options):
        super().__init__(**options)
        self.backend = backend
```

Each member, meaning each browser action Claude can call, then forwards to the backend. In the example, `navigate` calls `goto`, `left_click` calls `click`, and `screenshot` asks for a PNG capture. Every driver also needs a state report: `_browser_state` in Python, `browserState` in TypeScript.